`list_packages` is the quick tool in Anthropic's Python async tool loop example for the Claude Messages API. It takes no input, so its schema has empty `properties`, and the loop answers it right away. Its slow companion, `run_tests`, runs in the background yet has an equally ordinary definition, with a required string `package`.

```python
{
    "name": "list_packages",
    "description": "List the packages in the repository.",
    "input_schema": {"type": "object", "properties": {}},
}
{
    "name": "run_tests",
    "description": "Run the test suite of one package. A run takes minutes.",
    "input_schema": {
        "type": "object",
        "properties": {
            "package": {"type": "string", "description": "The name of the package"}
        },
        "required": ["package"],
    },
}
```